`RequestRawLiveStream()` on `IMeetingLiveStreamController` lets a non-host app in the Zoom Windows Meeting SDK ask for raw streaming permission at runtime. It takes two wide-string arguments, which in the Zoom plugin's sample are a bot name and a description URL. The app then listens for the `onRawLiveStreamPrivilegeChanged` callback, which signals when permission has been granted.

```cpp
IMeetingLiveStreamController* streamCtrl = meetingService->GetMeetingLiveStreamController();
streamCtrl->RequestRawLiveStream(L"My AI Bot", L"https://example.com/description");
```